**`ext-skills`, `ext-tasks` and `ext-server-card` under SEP-3392**

`ext-skills`, `ext-tasks` and `ext-server-card` are Model Context Protocol (MCP) extensions that SEP-3392 (Extension Lifecycle, created 2026-09-25) classifies as Beta. Beta is the stage at which an extension iterates with Extension Maintainer approval only and may make breaking changes. The classification moves their specifications to `specification/beta/`. Their identifiers and wire behavior do not change. The move has one cost: links to the old specification paths on the default branch break.